An application that needs a whole Claude API task to end after a set number of calls, or after a set number of seconds, enforces that cutoff in its own code, as a call cap or a task timeout. Bounding the tokens of one response is different, because the API does the enforcing there, through `max_tokens`. All three are stops, meaning hard limits that stay invisible to the model.